Owner and Primary Owner are the roles that can add your certificate authority (CA) for an MCP tunnel in Claude Enterprise when you use your own certificates. The sequence is that you create the CA first, and a holder of either role adds it in claude.ai afterward. The tunnel stack's setup component doesn't perform this step. It creates and adds the CA only under the setup token option.